**Q: We locked down who can use Claude in our Slack channels. Could people get around that by pulling it into a group DM? And whose budget does a group DM hit?**

A group DM isn't a loophole. In Claude Tag (Team and Enterprise plans), the restriction that an Owner sets on who can use Claude applies to group DMs just as it does to channels. If the Owner limited use to people in your Claude organization or, on Enterprise, to specific roles, that limit holds there too. As for cost, group DM work bills to your organization's usage balance, the same balance that pays for channel work.